**Does turning on orchestration mode tell Claude to spawn as many subagents as possible?**

It says otherwise. In Anthropic's Python example for the Claude API, which runs `claude-opus-5-6`, the `MODE_ENTER` system message asks for the Workflow tool (the example's subagent launcher) on every substantive task, "sized to the problem's natural decomposition rather than the maximum the tool allows." The same message tells the model to optimize for the most exhaustive, correct answer rather than the fastest one, and to work solo only on conversational or trivial turns. The message that ends the mode is shorter:

```python
MODE_EXIT = (
    "Orchestration mode is off. The Workflow tool's standard opt-in rule applies again."
)
```

Both are mid-conversation system messages, which need a supporting model and platform.